Diego leads a mixed team at an insurance firm: some developers work in Zsh on laptops and others in PowerShell. Three Claude models are deployed in the firm's Microsoft Foundry resource, and he wants Claude Code to use exactly those three on every machine.

Claude Code pins models through environment variables. For each deployed model, the matching variable is set to the deployment name. Diego's deployments are named after their model IDs, so Bash or Zsh users run:

```bash
export ANTHROPIC_DEFAULT_OPUS_MODEL='claude-opus-4-8'
export ANTHROPIC_DEFAULT_SONNET_MODEL='claude-sonnet-5'
export ANTHROPIC_DEFAULT_HAIKU_MODEL='claude-haiku-4-5'
```

PowerShell users run:

```powershell
$env:ANTHROPIC_DEFAULT_OPUS_MODEL = "claude-opus-4-8"
$env:ANTHROPIC_DEFAULT_SONNET_MODEL = "claude-sonnet-5"
$env:ANTHROPIC_DEFAULT_HAIKU_MODEL = "claude-haiku-4-5"
```

Each value is a deployment name, so a team that named its deployments differently would enter its own names. Only models that were actually deployed get a variable.